**One Day in the Life of a Temporary File: A Timeline for the Claude Files API in Java**

This timeline follows a PDF uploaded with the Claude Java SDK. It uses `client.files()` with no beta header, which needs SDK 2.56.0 or later; `client` is the SDK client object.

**Hour 0: the upload.** The program sends the file and sets its lifetime in the same call:

```java
import com.anthropic.models.files.FileMetadata;
import com.anthropic.models.files.FileUploadParams;
import java.nio.file.Paths;

FileMetadata temporary = client.files().upload(
    FileUploadParams.builder()
        .file(Paths.get("/path/to/doc.pdf"))
        .expiresInSeconds(86400L)
        .build());
System.out.println(temporary.id() + " " + temporary.expiresAt()); // an Optional
```

The value `86400L` is one day in seconds, and the clock begins at the upload itself. The last line prints the file's ID next to its expiry. `expiresAt()` returns an `Optional`, which holds a value here because a lifetime was set. For a file uploaded without an expiry, that `Optional` is empty.

**Hour 3: first use.** A message references the file by its ID. Three of the 24 hours are already spent, since the lifetime is measured from the upload and not from the first message.

**Hour 20: a request for more time.** A teammate asks to keep the file usable through the weekend. The request can't be met on this file, because an expiry is fixed once the upload is done.

**Hour 25: a late message.** A job still holding the old ID sends a message that references the file. The file has expired, so the message fails.

**After expiry.** The failure shows that messages can no longer use the file, but expiry is not a guaranteed-deletion control. A developer who plans to depend on expiry for data handling should first read File expiration at `https://platform.claude.com/docs/en/build-with-claude/files.md`.